Periods of 0.5, 1.5, 2.5, 3.5 and 4.5 are applied to five projected years of unlevered free cash flow, labelled 2024E through 2028E in the example layout. For every one of those years the sheet shows a discount factor and the present value of the cash flow, after which come the terminal FCF, the terminal value and the present value of that terminal value. This is the Discounting & Valuation template of the dcf-model skill, which Anthropic publishes in its financial-services repository for building discounted cash flow models in Excel.